Two product managers compare notes at a meetup about connecting their products to Claude. Dele's company would like to hand its app credentials to Anthropic. Mei's customers each have their own address and login details, which only they can enter.

Each case matches an auth type that Claude's MCP client supports, as listed in the auth reference of the `build-mcp-server` skill in Anthropic's mcp-server-dev plugin. Dele wants `oauth_anthropic_creds`: the partner provides its `client_id` and `client_secret` to Anthropic, and access is gated by user consent. Mei wants `custom_connection`: the user supplies the URL and credentials at connect time, an arrangement that the reference describes as "Snowflake-style".

The difference is who supplies the credentials, the partner in one case and the user in the other. For either type the contact is the same, so Dele and Mei both write to `mcp-review@anthropic.com`.